Eleven Claude models qualify for automatic SDK retries after a refusal on Amazon Bedrock (bedrock-runtime). By family, they are Fable 5.2, 5.1, and 5; Mythos 5.2 and 5.1; Opus 5.6, 5.5, and 5; Sonnet 5.6 and 5.5; and Haiku 5.5. The Mythos family stops at 5.1 on this platform, leaving out Claude Mythos 5. The retries are handled by client-side fallback, beta SDK middleware that works with the Messages API.